**Shell habit: I wrote `~/data/{keys,tokens}` in my Claude Code sandbox `denyRead` list to block two folders in one line. Will it expand?**

It won't. In `sandbox.filesystem` paths, braces are plain characters with no special meaning, and so are parentheses. Claude Code reads `~/data/{keys,tokens}` as a single directory whose name is `{keys,tokens}`, so it doesn't stand for `keys` or `tokens` as alternatives and neither folder is covered by it.

Spell out both paths as separate entries:

```json
{
  "sandbox": {
    "filesystem": {
      "denyRead": ["~/data/keys", "~/data/tokens"]
    }
  }
}
```

The same approach applies in the other filesystem lists, such as `allowWrite` or `denyWrite`.